# Splitting a ticket: "Add webhooks to the agent service"

The ticket read: "When someone pushes to GitHub, run an agent, and tell us when the session goes idle. Use webhooks." For a service built on Claude Managed Agents, that sentence hides two pieces of work with different requirements, so it was split.

## Ticket A: start a session from a GitHub push

*Sender:* GitHub. *Receiver:* our application.

This piece is regular application code. A route in our service accepts the push and calls `sessions.create()`. Anthropic has no wire format for a third-party webhook of this kind, and the Managed Agents webhook feature does not cover it.

Acceptance criterion: a push results in our handler calling `sessions.create()`.

## Ticket B: learn that the session went idle

*Sender:* Anthropic. *Receiver:* our application.

This piece uses Managed Agents webhooks. They flow only from Anthropic to us and report session and vault state, which is why they can fulfil this ticket and cannot start the session in ticket A.

The acceptance criteria follow the three fields of an endpoint registration:

- **URL.** The receiver is served over HTTPS on port 443, at a hostname that resolves publicly.
- **Event types.** The endpoint is subscribed per `data.type`, the field that identifies the kind of event. This ticket needs `session.status_idled`.
- **Signing secret.** The 32-byte value with the `whsec_` prefix is stored when the endpoint is created, because it is displayed only once.

The URL constraint and the `whsec_` secret describe deliveries from Anthropic, so they are criteria of ticket B alone.